**Can a Claude Code mod edit what I typed before it's sent? And would I see my original wording or the edited version afterward?**

It can, and you'd see the edited version. Handle `prompt.submit`, read the prompt from `e.text`, and pass a modified copy of the event to `next`, the next handler in the chain, by returning `next({ ...e, text: newText })`. This hook trims whitespace:

```javascript
on('prompt.submit', async ($, e, next) => {
  return next({ ...e, text: e.text.trim() })
})
```

This applies to a prompt typed as plain text. After the rewrite, both the transcript and your prompt history show the new text. If you'd prefer your message to stay as typed and only want to give Claude something extra, add to the event's `context` array and leave `text` alone.